`mcp.allowed_hostnames` in the settings file of self-hosted Claude Managed Agents covers more than the Model Context Protocol (MCP) servers themselves. For an MCP server that uses OAuth, the token endpoint's exact hostname must be listed as well. Without that entry, your server can't refresh the access token, and the agent loses access when the token expires. This example uses `auth.example.com` as the token endpoint's host:

```yaml
mcp:
  allowed_hostnames:
    - mcp.example.com
    - auth.example.com
```